**My Skill's script calls a weather service. Why won't that work through the Claude API?**

*It ran fine in Claude Code on my laptop, so I figured uploading it to the API would be a straight port.*

That assumption doesn't carry over. On the Claude API, Agent Skills (bundles of instructions and scripts that Claude uses when relevant) have no network access. They cannot call external APIs and cannot reach the internet, so a request to a weather service has no way out. Claude Code is different because a Skill there has the same network access as any other program on your computer. For the Claude API version, design the Skill so that none of its steps depends on an outbound call.